The `parse()` method belongs to the raw response that `client.messages.with_raw_response.create(...)` returns in the Anthropic Python SDK. A raw response is the form of a Claude API result that exposes headers and other metadata. Calling `raw.parse()` on it yields the `Message` object that a plain `client.messages.create()` call would have returned.

```python
import anthropic

client = anthropic.Anthropic()
raw = client.messages.with_raw_response.create(
    model="claude-opus-5-6",
    max_tokens=1024,
    messages=[{"role": "user", "content": "Define entropy in one line."}],
)
message = raw.parse()
print(message.to_dict())
```